**How an MCP client learns whether to ask for a refresh token**

Before requesting a refresh token explicitly, a Model Context Protocol (MCP) client needs to know whether the Authorization Server supports the scope used for that purpose. It can find out by reading the Authorization Server Metadata and looking for `offline_access` among the values of `scopes_supported`, then adjusting what it does. The place to look is the Authorization Server's metadata, since MCP Servers SHOULD NOT list the scope in their Protected Resource Metadata. SEP-2207 (created 2026-02-04) describes this detection method.